Showing a Claude model the elapsed time, and telling it that time matters, are two techniques with published guidance on Claude Platform. A developer building an agent on the Claude API might not think to search a page about spending for them, yet that is where they appear. The guidance is at `https://platform.claude.com/docs/en/about-claude/models/optimizing-for-cost-and-intelligence.md`, the page known as Cost Optimization.